Mei runs platform operations for a games studio and keeps a spreadsheet of every assistant the teams have built and each revision of it. The sheet is always out of date, so she wants a Go job to pull the inventory directly.

Two beta methods in the Anthropic Go SDK (anthropic-sdk-go) fit. `client.Beta.Bedrock.Agents.List` calls GET /v1/agents and needs only a context and params. `client.Beta.Bedrock.Agents.Versions.List` calls GET /v1/agents/{agent_id}/versions and also takes the ID of the agent whose versions she wants.

```go
// listParams:    anthropic.BetaBedrockAgentListParams
// versionParams: anthropic.BetaBedrockAgentVersionListParams
agents, err := client.Beta.Bedrock.Agents.List(ctx, listParams)
versions, err := client.Beta.Bedrock.Agents.Versions.List(ctx, agentID, versionParams)
```

Both calls return `*pagination.PageCursor[anthropic.BetaManagedAgentsBedrockAgentListItem]` and an error. The element is the list item type, which is a different type from the `anthropic.BetaManagedAgentsBedrockAgent` that `Agents.Get` returns, so one helper can handle both lists.